# Sample support ticket: "Terraform import produced an incomplete file"

**Customer report.** Using the Anthropic Terraform provider, I added an `import` block like this one for each existing object:

```hcl
import {
  to = anthropic_workspace.research
  id = "wrkspc_01AbCdEf23GhIj"
}
```

I then ran `terraform plan -generate-config-out=generated.tf`. The resource blocks were written for me, but several URLs are `null`, my skill has no files, and my telemetry destination shows no headers. Did the import lose data?

**Response.** The file is as expected. Generated configuration leaves out secrets, skill files and URLs, and you add them in `generated.tf` yourself.

| Imported resource | What to add | Why it's missing |
|---|---|---|
| Vault credential | Write-only arguments ending in `_wo` | Secrets can't be imported |
| Vault credential | `mcp_server_url`, `token_endpoint` | URLs are sensitive, so they're `null` |
| Agent | URLs in `mcp_servers` | URLs are sensitive, so they're `null` |
| Skill | `file` blocks | Skill files can't be imported |
| Deployment | The GitHub repository's `_wo` arguments | Secrets can't be imported |

Your `anthropic_beta_telemetry_destination` is a separate case. After the import it still has the request headers that it sends to your observability platform, including things like that platform's API key. They aren't in the file because the API never returns header values, which leaves `headers_wo` out of the generated block. If you want Terraform to manage those headers, set `headers_wo` and a new `headers_wo_version`, both in the same apply.

The import isn't finished yet. Once the values are in place, run `terraform plan` to check the result, and then `terraform apply` to complete it.